**Q: On Linux I added the org ID to Claude Desktop's managed settings file, the key is spelled right, and still nothing moves to Claude Enterprise. It's like the whole file is ignored. Is that possible?**

Yes. Claude Desktop can reject `/etc/claude-desktop/managed-settings.json` outright, for example because of its ownership, its permissions, or invalid JSON. A rejected file has none of its keys read, so `importThirdPartyHistoryIntoOrgUUID` never takes effect and nothing migrates from your cloud provider setup. Claude shows no error on screen when nothing migrates.

To diagnose it, open `main.log` in `~/.config/Claude/logs/` and search for `managed-settings.json`. Then check that the file is owned by root and that it's still valid JSON after your edit, with the organization ID in quotation marks.